An engineering manager reviews the notes her team's project assistant keeps between work periods. They contain full copies of bug reports alongside a remark that she prefers short status updates, and she asks which of these the assistant really needs to save.

Anthropic's November 13, 2026 guide "Building always-on agents" gives a rule of thumb: memory, which maintains continuity across an agent's many disjointed runs, should only hold what the agent can't look up again. If something already lives in another system, such as an issue tracker, a pointer should be saved instead. Under that rule, the copied bug reports would be replaced with pointers to the issue tracker, since the agent can look them up there again. Her preference for short updates, if it is recorded in no other system, cannot be looked up and belongs in memory.